The frontend-design skill contains a list of things Claude should never use, grouped as generic AI-generated aesthetics. The list covers overused font families (Inter, Roboto, Arial, system fonts), clichéd color schemes (particularly purple gradients on white backgrounds), predictable layouts and cookie-cutter design. The skill also tells Claude to vary themes, fonts and aesthetics, and never to converge on common choices such as Space Grotesk across generations. Anthropic included this skill, a set of custom instructions for building frontend interfaces, as an example in its November 19, 2025 article on creating Skills.